A corrected grader can leave the results of an eval hill-climb intact or show that they were chasing the wrong signal. Two measurements, taken while the old grades still exist, decide which: the number of cases whose grade changed and the order of the app's variants. An unchanged winner with its margin over the starting version preserved lets tuning of the Claude-powered app continue. A new order, or a margin now within noise, argues for restarting from baseline. This check precedes the overwrite in the grader disagreement remedy of `/claude-api hillclimb`.